**If I add `task-budgets-2026-03-13` to my Amazon Bedrock requests, do I get Claude's task budgets there?**

No. Amazon Bedrock does not support task budgets, so there is nothing for that value to enable. The name itself is right: `task-budgets-2026-03-13` is the beta header for the feature. It works on four platforms, all in beta: the first-party Claude API, Claude Platform on AWS, Google Cloud Vertex AI and Microsoft Foundry.

Note the difference between the two AWS options. Claude Platform on AWS is operated by Anthropic and has task budgets in beta, while Amazon Bedrock is a separate platform that lacks them. A team that wants task budgets and wants to stay on AWS should look at the former.